**Which errors should my handler expect from the Admin API call that reveals a tunnel token?**

One error code is specific enough to plan for by name. The Claude Admin API's Reveal Tunnel Token endpoint, `POST /v1/organizations/tunnels/{tunnel_id}/reveal_token`, can respond with HTTP status 403 and the code `sandbox_egress_restricted`. Your handler finds that code in the response body, at `error.details.error_code`.

It is not the only possible failure, because this call can also return the general HTTP errors that any method can produce, so keep a broader fallback too. Since the endpoint is deprecated and will be removed after a migration window, new integrations should use `/v1/tunnels` on the Claude API.